**What if Claude Code's sandbox isn't working on someone's machine? I don't want commands quietly running unsandboxed.**

Two keys in managed settings, the admin-deployed Claude Code configuration, make the sandbox a precondition:

```json
{
  "sandbox": {
    "enabled": true,
    "failIfUnavailable": true,
    "allowUnsandboxedCommands": false
  }
}
```

On an engineer's machine, Claude Code then refuses to start if the platform is unsupported or a sandbox dependency is missing. Should the sandbox fail later, Claude Code refuses each sandboxed command. A command that fails inside the sandbox also can't be retried outside it. These keys don't remove every route around the sandbox: `sandbox.excludedCommands`, which runs commands outside it, has no managed-only lock, and an engineer can still run an unsandboxed command at the `!` prompt.